Last release, Andre shipped a Claude Code plugin with a mistake in its server configuration and learned about it only when users said the ticketing tools were missing. As release manager, he wants to catch that kind of error before publishing.

`claude plugin validate` covers it. A plugin declares its MCP servers, which give Claude tools from external systems, in `.mcp.json` at the plugin root. The validator checks that file, and any server entry that Claude Code would drop at load time is reported as an error. Andre runs it in his shell from the plugin directory:

```bash
claude plugin validate .
```

This `.mcp.json` check requires Claude Code v2.1.281 or later, so he makes sure the machine doing the validation has at least that version. As a final confirmation he loads the plugin and runs `/mcp`, where servers are listed as `plugin:<plugin>:<server>`.